A game studio prototyped its asset-pipeline agent on the Claude API and is now porting it to Amazon Bedrock (bedrock-runtime). The artists like the step notes, and the engineer wonders whether they carry over and where the beta name goes. They do carry over. Progress updates, Claude's short notes between tool calls, are in beta on the Claude API, Amazon Bedrock, Amazon Bedrock (bedrock-runtime), Claude Platform on AWS, Claude Models on Google Cloud (both Anthropic managed and Google managed) and Microsoft Foundry, for supported models. Bedrock-runtime has its own rule: send `thinking-display-updates-2026-08-18` in the `anthropic_beta` array of the request body. The relevant part of the JSON body, alongside the `"updates"` display value:

```json
{
  "anthropic_beta": ["thinking-display-updates-2026-08-18"],
  "thinking": {"type": "adaptive", "display": "updates"}
}
```